Three platforms offer Claude's cross-language capability through Managed Agents in addition to the Messages API, with no Claude model excluded on either one. A project that answers Hindi chat messages with Messages API calls and also runs French-language work in Managed Agents fits any of them. They are the Claude API, Claude Platform on AWS, and Claude Models on Google Cloud (Anthropic managed), and the capability is called multilingual support.